A top-N ranking of connectors needs no direction setting on the Claude API's Get Connector Usage endpoint (Claude Enterprise plan, `read:analytics` key): naming a metric in `order_by` sorts descending by default, while the endpoint's sort column, `connector_name`, defaults to ascending. The direction is changed with `order`, set to `asc` or `desc`, which acts on `order_by` or, absent that, on the default field. Sent alone, `order` draws a 400 alongside `group_by[]` or filters on `product`, `rbac_group_id` or `user_id`.

```
GET /v1/organizations/analytics/connectors?date=2026-06-10&order_by=distinct_user_count&limit=10
```